# Who, why, what, where, when: the anatomy of an `anthropic_access` activity

Each time an Anthropic employee views covered content, Access Transparency writes an `anthropic_access` activity to the organization's Compliance API Activity Feed. The activity has a unique string `id`, and most of its remaining fields answer five questions.

**Who?** The `actor` object never varies: `{ "type": "anthropic_actor", "email_address": null }`. Individual employee identity is not disclosed. The team is disclosed, through the string `accessor_department`, for example `Safeguards`.

**Why?** The enum `reason_code` states the reason, for example `safety_review`.

**What?** The `resource_details` object points to the content. Its `type` enum currently has one value, `message`, and is extensible for future resource types. Its `id` is a string or null. A `parent` field is meant for the content's parent, such as the conversation ID containing a message, but it is currently `null` or omitted until resources with parents are supported.

**Where?** The owning organization appears twice, as the tagged ID `organization_id` (`org_...`) and as `organization_uuid`. The workspace appears as `workspace_id`, a string or null, and as `workspace_uuid`, which is present only when the access was scoped to a workspace. Because `workspace_uuid` isn't a leaf field of the transparency log (beta), the append-only, signed record of these events, an inclusion proof does not cover it.

**When?** Two RFC 3339 strings apply. `accessed_at` is the moment of access, which might precede the activity's appearance in the feed. `created_at` is when Anthropic recorded the event. Visibility usually follows shortly after `created_at`, though it can lag.